**What does Ruby's `MessageParam.new` do with a role it doesn't know?**

*Roles come from our database, and a few rows have blanks or odd values. I pass each row in as a hash.*

It raises an `ArgumentError`. In the Claude Ruby SDK v2 (API version `2026-10-21`), `Anthropic::MessageParam.new` picks a class according to the role, and it raises when `role:` is absent or is anything other than user, assistant, or system. Clean up or skip those rows first.

How you pass the row matters too. The method takes keyword arguments only, so expand the hash with a double splat:

```ruby
Anthropic::MessageParam.new(**hash)
```

A bare positional hash doesn't fit that keyword-only signature.